Maintenance of a Claude Enterprise MCP tunnel covers more than expiry dates. It also includes:

- **Applying a change**, which deploys a new route or setting.
- **Changing the rollout strategy**, needed when a Helm install must run at the tunnel client limit.
- **Removing a tunnel**, which you do for any tunnel that you retire.